**Q: How does the Bio-Research plugin's problem selection workflow judge whether my project would matter?**

Impact Assessment is Phase 4 of the complete workflow in Skill 9 of Anthropic's scientific-problem-selection skill. It uses Skill 3 and takes about 2-3 days. You categorize your project type, select an appropriate optimization function (a two-axis measure for evaluating the project), score yourself on both axes and compare the result to benchmarks. You also articulate value system alignment and develop a communication strategy for different audiences. The output is a 2-page Impact Assessment Document.

The phase's literature search, Literature Integration Point 3, identifies high-impact exemplars in your field, analyzes their framing and evaluation, benchmarks your potential impact and clarifies what the field expects.